Two permission checks face a pipeline that keeps Claude Platform's Workload Identity Federation (WIF) setup in code. The first concerns the credential: the service-account, issuer and rule endpoints turn away Admin API keys, even for a plain list call. The second concerns what the pipeline writes: federation rules can be created or changed by an OAuth caller only with the scope `workspace:developer` or `workspace:inference`. The credential that passes the first check, and remains subject to the second, is an OAuth token with the `org:admin` scope.